**Half a story on screen, or half a result in a background job**

How an application recovers a partial Claude API response can depend on who is affected. If error-handling code catches it and a rerun carries no UX penalty, retry the request. To keep what was already written, put its final text into a user message: "Your previous response was interrupted and ended with `[previous_response]`. Continue from where you left off." Neither path needs a prefilled last assistant turn, which Claude 4.6 and later models and Claude Mythos Preview reject. The scenario is known as continuation.